**Q: Getting `406 Not Acceptable` from my local MCP server with curl. I already send `Content-Type: application/json`, so isn't that enough?**

No, that header alone isn't sufficient. A Streamable HTTP server built in JavaScript with the MCP TypeScript SDK, like the `roll_dice` server you might build for Claude Code, also requires an `Accept` header on each POST and answers `406 Not Acceptable` when it's missing. Send both headers:

```bash
curl -sS -X POST http://localhost:3000/mcp \
  -H 'Content-Type: application/json' \
  -H 'Accept: application/json, text/event-stream' \
  -d '{"jsonrpc":"2.0","id":2,"method":"tools/list","params":{}}'
```

The value to use is `application/json, text/event-stream`. With it in place, the server replies with a server-sent event containing the JSON-RPC result, which for this request is its list of tools.